**I'm porting a Claude admin script from Python to Java and `client.organization` doesn't match what I see there. Is the Admin API missing from that SDK?**

It's there, spelled differently. In Java the Admin API endpoints for managing your organization hang off a method call, `client.organization()`. The Anthropic SDK names the entry point according to each language:

* General form, used in Python: `client.organization`
* Java and Rust: `client.organization()`
* C# and Go: `client.Organization`, with a capital O
* PHP: `$client->organization`

Should you want to run the same operations from a terminal while you port, the `ant` CLI groups them under `ant organization`.